**Q: My approval function for the Python computer toolset returns `"yes"` when I okay an action, and the click still gets refused. Is that a bug?**

No, that is the intended behavior. The Anthropic Python SDK's computer toolset (subclassed from the beta class `BetaAbstractComputerToolset20260801`) asks the callback you pass as `confirm=confirm` before each call runs, and it accepts exactly one answer as approval: `True`. A `"yes"`, a `None` or anything else counts as a refusal. An exception inside the callback refuses the call as well. If you want to choose the wording of a refusal, raise `ToolError` from `anthropic.tools`:

```py
from anthropic.tools import ToolError

def confirm(context) -> bool:
    if ask_user(f"Allow {context.member}?") != "yes":  # ask_user is your own prompt
        raise ToolError("The operator declined this action.")
    return True
```

A real prompt should also display the call's input, with invisible characters escaped.